One tweak to a parking-permit helpdesk bot on the Claude API looks slightly faster, but the gain is smaller than the run-to-run variation. The developer's rule of thumb says to delete anything unproven.

A measured latency search has a status for this case: "can't tell". It applies when a change's seconds are within the noise, or when its quality is within the noise of the bar, the minimum quality agreed for the eval. The status is recorded with a one-line reason.

What happens next depends on the point estimate. Where it is favorable, as here, the change stays in play. It is then added, on its own turn, to the set of kept changes that cost neither quality nor money, and that combination runs on each model, effort and thinking configuration carried forward.